**Is chunking pointless when a document fits in one request?**

*I've assumed that chunk-and-combine is only a workaround for context limits and adds nothing otherwise. True for legal summaries with Claude?*

Only partly. Meta-summarization, which means summarizing chunks separately and then merging those summaries into a final one, isn't strictly necessary for a document that fits within Claude's context window. It becomes essential in two cases: when a document exceeds the context window, and when you summarize multiple related documents together. The mistaken part is that it adds nothing elsewhere. Even where it is optional, the technique often captures additional important details in the final summary that a single-summary approach missed. That benefit is frequent, not guaranteed, so compare both outputs on your own agreements.